# Comparison: which glitches in the assistant-ui Managed Agents quickstart clear themselves

Problems in the assistant-ui × Claude Managed Agents quickstart (anthropics/claude-quickstarts) differ in how much intervention they need. The "tail" below is the open SSE event stream, and a "gate" is the Allow/Deny prompt on a `bash` command.

| Situation | Likely cause | Resolution |
|---|---|---|
| Empty transcript behind an error banner | The chat's first history fetch failed while the tail stayed healthy | It self-heals on the next send, which re-awaits the load, or on a tail hiccup |
| Two parked custom-tool calls retry out of step | Both result POSTs failed and share one backoff timer | They converge, since every success or failure re-sweeps the pending set |
| Nothing streams, no error | The streaming gate is off | Replies still arrive, whole |
| Chart never renders, session stuck idle | The tab closed before the `show_chart` result was sent | Re-open the chat so the controller answers pending custom tools on attach |
| Approve does nothing | Two servers on port 3000, or a raced confirmation | Check the port, look for a 400 on `/confirm`, re-open the chat to re-fold the current `requires_action` |
| Gate reappears after a click | `/confirm` failed and the optimistic settle rolled back | Read the response body for the real error |
| `400 no non-archived thread is waiting on tool_use_id` | Confirmations raced when sent singly | Batch them into one `events.send` |

The first two rows were deliberately left unfixed after review, because fixing them costs more complexity than they are worth. The second hard-stalls only if one call silently exhausts all its attempts first. For the third row, if no reply ever arrives, DevTools → Network should show `stream` as a pending `text/event-stream`.